Find, empty, archive, delete: that sequence removes an end customer's Claude Platform user profile when workspaces have it attached. Finding means paging through the entire workspace list for the profile's ID in `user_profile_id`, repeated in each AWS account and region in use on Claude Platform on AWS. Emptying means retrieving needed data and deleting whatever must be erased. Archiving is irreversible and halts the workspace's requests. The profile delete follows. You can archive in the Claude Console, but the procedure otherwise uses the Admin API, which requires admin access.